**Must we adopt a new dashboard product to look at traces from Claude?**

*Procurement takes months here, so I'm hoping not.*

You can view the traces in the observability platform your team already has. Claude's tracing uses OpenTelemetry, a vendor-neutral standard supported by most observability platforms. The spans from the Claude API and the Anthropic SDK use attributes from the GenAI semantic conventions, so a platform that supports those conventions can recognize them without extra setup. That leaves two things to check with your current vendor: whether the platform supports OpenTelemetry, and whether it supports the GenAI semantic conventions. The no-extra-setup recognition applies to platforms that support the conventions.